Fiduciary-Grade AI™ is the name Thomson Reuters gives to its approach to professional AI. As the company describes it in an Anthropic article dated July 8, 2026, the term means AI that is grounded in authoritative content, shaped by deep domain expertise, and embedded directly into professional workflows. The stated goal is outputs that are transparent, verifiable and defensible when the stakes are high.